**Can Anthropic tell my customers' traffic apart?**

*I assumed everything my platform sends to the Claude API looks like one blob of traffic, so one bad customer's behavior can't be singled out. True?*

Not if you use user profiles. A user profile lets Anthropic distinguish an end customer's traffic from your own and from your other end customers' traffic, so a restriction or a ban can apply to a single profile. For that to work, you send the user profile's ID on every request you make for that end customer.

Order matters if you also plan to send the customer an enrollment link to Anthropic's Verification Portal, where they link the profile to their Anthropic organization. Create the user profile first, because it must exist before a link can be created for it.